A podcast company feeds long transcripts to Claude Opus 5.6 and packs each request as full as it can. Its engineer keeps two spreadsheets, one for spending and one for remaining room per request. He has learned that the Claude API inserts a short note about the model's approximate writing speed into the system prompt, and he wonders which spreadsheet it belongs in.

It belongs in the second one. The note's text isn't billed, so the cost figures stay as they are. It does count toward the context window, and toward a task budget if the request has one, so tightly packed requests need to allow for it. There is one visible effect as well: Claude Opus 5.6 might mention its speed or repeat the note, which can show up in the show notes that it drafts.